# Rules for an automated check on Claude Managed Agents code

A platform team can flag common mistakes in code that uses Claude Managed Agents (beta) before a human reviews it. In these rules, an *agent* is the persisted configuration and a *session* is one run that references it.

**Rule 1: unguarded `agents.create()` in runtime code.**
Flag the call when it sits at the top of a handler, worker or scheduled job. *Message:* "This creates an agent on every invocation. Orphaned agents pile up, and each call pays the create latency for nothing."
*Allowed:* the call appears in a setup script or inside an `if agent_id is None:` block.

**Rule 2: the agent ID is never persisted.**
A guard only helps if the ID survives between runs. *Message:* "Save the returned ID in a config file, environment variable or secrets manager. Each run should load it and call `sessions.create()`."
*Allowed:* the agent is a version-controlled file synced with `ant apply`, which records the ID in `claude-lock.json`.

**Rule 3: direct updates to an agent listed in `claude-lock.json`.**
*Message:* "This agent is managed with `ant apply`. Edit its file and re-run the command. After an update made outside the files, the next `ant apply` refuses to run."

**Rule 4: `vault_ids` passed to `sessions.update()`.**
*Message:* "`vault_ids` attaches only when the session is created. Mid-session, `sessions.update()` changes `tools` or `mcp_servers`."

**Rule 5 (advisory): `sessions.update()` called on every session with the same change.**
*Message:* "This call affects one running session and leaves the agent object as it is. If every run needs the change, update the agent with `POST /v1/agents/{id}`, or edit its file if `ant apply` manages it."